Mei's Claude Code plugin ships an indexing program that must find three things on any machine: its own binary, a place to keep its index between runs, and the project to scan. She has been asking users to edit absolute paths by hand.

A plugin's MCP (Model Context Protocol) server configuration supports path placeholders. `${CLAUDE_PLUGIN_ROOT}` resolves to the plugin's installation directory, `${CLAUDE_PLUGIN_DATA}` to its persistent state directory, and `${CLAUDE_PROJECT_DIR}` to the stable project root.

```json
{
  "mcpServers": {
    "indexer": {
      "command": "${CLAUDE_PLUGIN_ROOT}/servers/indexer",
      "args": ["${CLAUDE_PROJECT_DIR}"],
      "env": { "INDEX_DIR": "${CLAUDE_PLUGIN_DATA}" }
    }
  }
}
```

The fields that get substitution depend on the transport. For `stdio` servers like Mei's, they are `command`, `args` and `env`. For `http`, `sse` and `ws` servers, they are `url`, `headers` and `headersHelper`.